**Q: We have several Render workspaces. I assume the Render connector for Claude acts on all of them at once?**

That assumption is mistaken. Everything Render's official MCP server does, from creating services to reading logs, is scoped to a workspace that you choose. The server, which is the Render connector in the Claude marketplace, includes three workspace tools: `list_workspaces`, `select_workspace` and `get_selected_workspace`. With several workspaces, the one you pick sets the boundary for the actions that an AI app or agent takes through it.